Tomasz manages IT for a mid-sized engineering company. Leadership has decided that staff in several departments should be able to hand longer jobs to Claude, and the deployment has landed on his desk. He has a blank project plan and a folder of end-user tutorials that say little about his side of the work.

The product in question is Claude Cowork, in which people brief Claude on a task, step away, and come back to results ready for review. For admins and IT teams rolling Cowork out to an organization, two resources are the recommended starting points: the enterprise admin guide and the rollout playbook. Tomasz should begin with those two, since they are the ones aimed at his role.